# Review of a Draft Claude Code Settings Policy

An administrator circulated the following plan for a team's Claude Code settings. The reviewer's comments follow it.

```text
1. Publish a managed availableModels list and nothing else for models.
2. Use "*" as the tool name in an allow rule.
3. Use "*" as the tool name in a deny rule for a locked-down profile.
4. Keep bundled skills out of the model's view.
5. Expect one invalid entry to void the remote-managed settings.
```

**Line 1 is incomplete.** The `availableModels` list is the model allowlist. To have it constrain the Default model as well, enable `enforceAvailableModels`, the managed setting added in Claude Code 2.1.175 (June 12, 2026). With it on, a Default that would resolve to a disallowed model falls back to the first allowed model, so the order of the list matters. It also stops user and project settings from widening the managed list.

**Line 2 will be rejected.** Under version 2.1.166 (June 6, 2026), allow rules rejected non-MCP globs.

**Line 3 works, with a broad effect.** That release added glob patterns in the tool-name position of deny rules, and `"*"` denied every tool. Watch startup output too, because unknown tool names in deny rules raise a warning there.

**Line 4 has a matching control.** Version 2.1.169 (June 8, 2026) added `disableBundledSkills` and `CLAUDE_CODE_DISABLE_BUNDLED_SKILLS`. Their reach is wider than the line suggests, since workflows and built-in slash commands are hidden from the model too.

**Line 5 describes older behavior.** Version 2.1.169 changed it: the valid policies were applied and the validation error was surfaced, where previously the whole payload had been dropped silently.